A QA engineer, Lucas, has tested verification agents before and found the exercise hollow. His sample records had no connection to each other, so the checking step had nothing to compare a claim against.

The guided demo in Anthropic's `anthropics/agent-sdk-workshop` repository avoids that problem, because its fictional company data is interlinked. For example, the departing CPO of Ironvane Freight Systems shows up in the hiring news of Tinplate Merchant Systems. That link gives the demo's fact-checker sub-agent, one of the specialists the main agent delegates to, something real to verify. Lucas can see delegation begin at Stage 2 by turning on `ENABLE_SUBAGENTS` in `config.py` and running `./workshop demo` from the repository root. The linked data is in `mock_data/*.json`, which is not edited.